# Glossary: customer-managed encryption on Claude Platform

**Customer-managed key (CMEK).** An encryption key that stays in your organization's own key management service and that Anthropic uses to encrypt your data. It is the key you attach to a workspace in the Claude Console.

**Key management service.** The place where the customer-managed key is created and held. Three are supported: AWS KMS, Google Cloud KMS, and Azure Key Vault.

**Enterprise Frontier Safeguards (EFS).** A beta offering that is one route to CMEK access. An organization that uses EFS obtains access through the EFS setup on Claude Platform. EFS is not a requirement for holding your own key.

**Enterprise Data Controls.** Another way to get CMEK access, which an organization applies for. An organization without EFS can also contact its Anthropic account team about access.

**Customer-owned storage.** An arrangement in which a workspace's data is written to a bucket that your organization owns. The alternative is Anthropic-managed storage.

**Bucket's key.** The key created together with the bucket and roles for customer-owned storage. Its job is to encrypt the bucket, and it is never the key attached to the workspace. When a workspace has both customer-owned storage and a customer-managed key, don't use one key for both purposes. They must be two separate keys.

**Sealed Safety Data.** A type of data in the bucket that is encrypted twice on such a workspace. Anthropic encrypts the content under the customer-managed key before writing it, and the storage service then encrypts the stored object under the bucket's key.

**Transcripts and Safety Cases.** Types of data in the bucket with a single layer of encryption. The bucket's key alone encrypts them, even when the workspace has a customer-managed key.